**Files and beta status when leaving the Messages API**

A team has a folder of files to process and is considering moving the job off Claude's Messages API. On the alternative surface, those files need a way in: either the team uploads them or it mounts a GitHub repository. The team would also be adopting a beta product. Both points, the file requirement and the beta status, are the trade-offs that come with choosing Claude Managed Agents.